Claude's Tool access setting, which controls how connectors (connected services) load into a conversation, has recommended modes by library size. For 10–30 tools with mixed usage, the recommendation is Auto, where Claude decides dynamically what to load. For 30+ tools or multiple connectors connected, the recommendation is On demand or Auto. On demand loads only the most relevant connectors after a search. The setting is available for all users on Claude, Cowork, Claude Desktop, and Claude Mobile.